**Locating an AWS bucket behind External Storage**

Three values describe an AWS bucket used as External Storage: the owning account's 12-digit ID, the bucket name with no `s3://` prefix, and the AWS region. The Anthropic Terraform provider reports them as `account_id`, `bucket_name` and `region`. They sit in the `aws` block, one of two nested blocks (the other is `gcp`) inside `provider_config` on every item that `anthropic_beta_external_storages` returns.